One question, typed in a Slack channel, shows what Claude Tag's memory holds for that channel:

```
@Claude what do you remember about this channel?
```

Memory here means the notes Claude keeps and reads while it works in the channel. Those notes accumulate for the team, and anyone in the channel can correct an entry or remove it.